A paraplanner spends his mornings starting plans for new households, revising existing ones and hunting for the right file among many. He wants to know whether those chores can be done from Claude. The Conquest MCP Server, which connects Conquest to Claude, provides 21 tools, and four of them match his routine by name. The tool `create_plan` is for creating a plan, and `update_plan` is for updating one. To find what already exists, `list_plans` lists plans and `search_plans` searches them. The remaining 17 tools in the Conquest MCP Server include ones for plan data, plan authoring and strategies from Strategic Advice Manager® (SAM), Conquest's AI expert system.